While wiring a podcast-guest research assistant to swap its cloud token for Claude API access, a developer plans to send just the token and let Anthropic figure out which trust entry applies.

Workload Identity Federation does not work that way. Anthropic evaluates federation rules by ID and performs no implicit rule search. A federation rule (`fdrl_...`) maps a signed JWT from a registered identity provider to a service account, and the client must specify which rule to use in the exchange request.

Anthropic then verifies the JWT against that rule's match criteria. Every configured matcher has to pass. If the assistant's rule sets both a `subject_prefix` and an exact `audience`, a JWT with the right subject and the wrong audience is not accepted, and Anthropic does not go looking for another rule that might fit.